**`modelSettings` in a Claude apps gateway policy**

An organization's `modelSettings` entries, placed in a managed policy's `cli` block in `gateway.yaml`, keep the full context window in Claude Code terminal sessions signed in to the Claude apps gateway. Without them, sessions on Opus 4.7 and later, Sonnet 5 and later, Haiku 5.5, and the Fable models compact by default near 400K tokens on Claude Code v2.1.334 or later. Policies keyed `code` take the entries in the `code` block.